**Q: Rating every reply from our Claude support bot by hand won't scale. Can I automate checking whether the answers address what was asked?**

You can. The metric you are describing is response relevance: how well Claude's reply addresses the customer's specific question or issue. Take a set of conversations and rate the relevance of each response in them. For scale, use LLM-based grading, which means a language model does the rating.

Target a relevance score of 90 percent or above. As an example from car insurance support, if a customer asks whether home charging equipment for an electric vehicle is covered, a relevant reply speaks to that coverage. Relevance is not the same as correctness. Whether the company and product details are right is tracked as response accuracy, with its own target of 100 percent.